A grant-writing nonprofit has Claude pull up funder announcements, long application guides and academic studies. The staff know the sizes in kilobytes but cannot turn them into a cost.

Content retrieved with the web fetch tool on the Claude API has typical token sizes to plan with:

- An average webpage of 10 kB uses about 2,500 tokens.
- A large documentation page of 100 kB uses about 25,000 tokens.
- A research paper PDF of 500 kB uses about 125,000 tokens.

Web fetch adds no fee beyond standard token costs, so these counts drive the estimate. On Claude Sonnet 5.6, where base input is $2 per million tokens, reading one such paper into the context costs about $0.25 in input, and one average webpage about half a cent. The `max_content_tokens` parameter can limit oversized fetches.